Partway through cutting a Claude app's spend with `/claude-api cost-optimize`, a developer may be sent off to build an eval first. Once that eval has its baseline, the commit question gets settled (commit the eval, commit it with transcripts, or leave it uncommitted), and then the cost work resumes. No new workflow is suggested at that point. The same return path applies to detours from `hillclimb`, `latency-optimize` and `migrate`, and it is how `/claude-api build-eval` behaves whenever one of those four is the caller.